**Q: We're an in-house team. Do we have to pick a matter every time we run the privacy-legal DPA review?**

Not by default. The dpa-review skill in anthropics/claude-for-legal, which reviews Data Processing Agreements (DPAs), checks `## Matter workspaces` in the practice-level CLAUDE.md. When `Enabled` is `✗`, the default for in-house users, it uses practice-level context and the matter machinery stays invisible. The question arises only when matter workspaces are enabled and no matter is active. In that case the skill asks which matter the work is for and prompts you either to say `practice-level` or to run:

```
/privacy-legal:matter-workspace switch <slug>
```